**Q: I do merchandising, so what I care about is products: what sells where, what gets bought together. Does the Commerce Layer Metrics plugin for Claude have anything aimed at that?**

It does. The Commerce Layer Metrics MCP server, listed in the Claude marketplace, exposes tools for the Commerce Layer Metrics API, and its product-focused ones include:

- `fbt`
- `frequently-bought-together-products`
- `best-selling-products-by-market`
- `customers_that_bought_a_specific_product`
- `last-carts-with-a-specific-product-from-a-specific-market`
- `number-of-products-per-order-by-country`

Going by the names, `best-selling-products-by-market` fits your first question and `frequently-bought-together-products` fits your second. Two details matter if you refer to these tools by name. `fbt` and `frequently-bought-together-products` appear as separate entries, and `customers_that_bought_a_specific_product` is written with underscores, while the other multi-word names use hyphens.